The **Appearance** tab of an OAuth app for signing in with Claude (beta) is where the homepage and logo go once the app exists in the Claude Console. Enter the homepage, click **Save changes**, and upload the logo after that. The **Settings** tab handles a separate case: if your product and your connector use different redirect URIs, add the other URI there and click **Save changes**.